**We run a nightly job that looks for missed Anthropic organization webhook events. Is a schedule alone sufficient?**

A regular interval such as once a day is the baseline, but three moments deserve an extra run. Organization webhooks are in beta on the Claude API, and a catch-up means confirming that the endpoint's `state` is `enabled` and then checking the resources that its events cover. Run one:

* when you first add event types to an endpoint,
* after your endpoint has had an outage,
* after you turn an endpoint back on.

The last two follow from how delivery works. Anthropic drops an event once its few retries fail, it skips events for a disabled endpoint without sending them later, and it tells you about neither.